A construction-estimating tool saves whole conversations, including the model's reasoning, so that work can resume later. Sometimes it resumes on an older model, sometimes under a partner firm's API account, and sometimes after a user has corrected an early measurement in place.

The saved reasoning consists of thinking blocks, and they are not freely portable. On Claude Opus 5.5 and Claude Sonnet 5.5, thinking blocks are tied to the model and the conversation. Claude Opus 5.6 and Claude Sonnet 5.6 set three limits:

- Their thinking blocks don't carry to earlier models.
- The blocks work only in the account that produced them or one linked to it.
- The history-editing check, which concerns edits to earlier turns, is enforced for every account.

On the 5.6 models, the tool should resume on the same model and account, and send corrections as new messages, leaving earlier turns unedited.